**Sequence of a root-cause-capa run, from setup to customer pack**

The root-cause-capa skill belongs to the Claude for Manufacturing plugin, published in the GitHub repository anthropics/claude-plugins-official. A run follows this order.

**Setup.** From the task's own folder, and without ever using `cd` to enter the plugin, Claude runs the setup finder:

```
python3 -I <this skill's folder>/../../shared/scripts/plant_setup.py find
```

After completing `setup_page_first`, it reads the profile found at `profile_path` and any rate found at `rates_path`. Clock information for each system, the shift boundary and the skew self-check are taken from `## Plant context`.

**Evidence.** Sensor history, inspection measurements, maintenance records and prior tickets are placed on one verified timeline.

**Analysis.** Pattern checks run in code, and ranked candidate causal chains are proposed.

**Condition for reporting.** The nonconformance report (NCR) must cite a requirement, since a nonconformance exists only against one. An NCR without one stops the 8D, the customer pack and the diff, and the user gets a pointer to the `ncr-writeup` skill. The ranked candidates and the evidence appendix are still produced in that case, but they carry a draft label and are kept out of the 8D.

**Report.** The skill drafts the 8D, a corrective action report in sections D1 to D8. Six sections are populated, namely D1 through D5 and D7. The other two, D6 and D8, are left as placeholders.

**Release.** The customer pack is redacted in the form of a reviewable diff, and nothing leaves until it has been approved.